One of Farid's integrations is written in JavaScript and another in Python. As a backend engineer, he wonders whether a single configuration file in his Claude Code plugin can describe both.

The sample plugin enterprise-devops mixes the two. It is the advanced example in the plugin-structure skill, from the plugin-dev plugin in Anthropic's anthropics/claude-plugins-official repository. Its `.mcp.json` has a top-level `mcpServers` object, and each named MCP server in it has `command`, `args` and `env` fields. Three servers are defined: `kubernetes` and `github-actions` run with `node`, and `terraform` runs with `python`. The Python entry reads:

```json
"terraform": {
  "command": "python",
  "args": ["${CLAUDE_PLUGIN_ROOT}/servers/terraform-mcp/main.py"],
  "env": {
    "TF_STATE_BUCKET": "${TF_STATE_BUCKET}",
    "AWS_REGION": "${AWS_REGION}"
  }
}
```

Because `command` is set per server, Farid can give each entry its own runtime.